Guidance on using Runway's official SDKs, and on integrating models, Model Routers, Recipes, Workflows and live avatars, is available as a set of skills in a Claude marketplace plugin. That plugin, Runway Dev, is meant for developers putting generative media into their software. What its skills offer is guidance; actual media generation happens through the Runway API in the developer's own application.